**The conversation record and thinking blocks inherited by Claude Fable 5.1**

The conversation record is what Claude Fable 5.1's prefix check uses to confirm that the conversation before a replayed `thinking` block is unchanged. A block produced by an older model, such as Claude Opus 5, holds no such record for Claude Fable 5.1 to compare. Editing the history ahead of one of these inherited blocks therefore leaves it valid. In a Claude API conversation migrated from Claude Opus 5, only the turns that Claude Fable 5.1 generates after the migration can fail the prefix check.